The scvi-tools troubleshooting guide in Anthropic's bio-research plugin specifies what a report of an scvi-tools issue should contain. Four items belong in it: the scvi-tools version, which `scvi.__version__` returns; the Python version; the full error traceback; and a minimal reproducible example. The first item can be printed like this:

```python
import scvi

print(f"scvi-tools: {scvi.__version__}")
```